Adaptive thinking, where the model chooses how much to think, is not an option on three Claude 4.5 models. For these, thinking stays off until the request enables the legacy manual extended mode, `type: enabled` with a `budget_tokens` value. The models in question are Claude Sonnet 4.5, which is retired apart from Amazon Bedrock's `bedrock-runtime`; Claude Opus 4.5 (`claude-opus-4-5-20251101`), which carries deprecated status on Anthropic-operated platforms; and Claude Haiku 4.5 (`claude-haiku-4-5-20251001`).